**Is there a way to get Claude to write SQL that actually uses our DataHub metadata instead of guessing table names?**

Yes. The Claude marketplace on claude.com lists a plugin called DataHub Cloud, and writing SQL grounded in real metadata is one of the four jobs named in its listing. The other three are searching the DataHub catalog, tracing lineage, and checking data quality. The plugin does all of this through the DataHub Cloud MCP server, which is the connection that Claude uses to reach the catalog. Its marketplace page, at claude.com/marketplace/plugins/datahub-cloud, offers an "Add to Claude" link.